**New member approval setting and Claude invite links**

The new member approval setting of a Claude Team or Enterprise organization generally doesn't apply to invite link joins: those members are added automatically regardless of it. There are two exceptions. On some plans, people with a university email address (such as .edu or .ac.uk) follow the setting and may need admin approval first. Also, if the organization has reached its seat limit, requests from anyone using the link wait for an admin.